The Craft.io MCP server connects Claude to Craft.io, a product management platform, through the Model Context Protocol (MCP). Craft.io's Claude marketplace listing says that with this server Claude can query and manage backlog items, draft PRDs (product requirements documents) grounded in real customer evidence, and prioritize work across workspaces and portfolios. According to the listing, the user does all of this without leaving their AI workflow.